Planning next year's rollout, a platform engineer reads that Claude Code's built-in safety check ends for all organizations on February 16, 2027. His colleagues have Claude click and type on websites in Claude Desktop on third-party (3P), and he wants to know what checks those actions afterward.

For the built-in browser in **Manual**, **Accept edits**, and **Auto mode**, the organization's model provider does the review after the built-in check ends, where Auto mode is available. An action that doesn't get a review waits for the user's approval or doesn't run.

He should check one exception against his configuration. If `builtinBrowserDefaultDomainPolicy` is `block`, some actions in **Manual** and **Accept edits** mode can run without a review on the sites listed in `builtinBrowserAllowedDomains`. If he uses that policy, each entry in the list is a site where unreviewed actions are possible.